**What PHP code catches when a Claude API call fails**

If a Claude API request fails on the network, the PHP SDK throws `APIConnectionException`. When a response arrives with an error status, the status selects the class. A 400 gives `BadRequestException`, a 401 gives `AuthenticationException`, a 403 gives `PermissionDeniedException`, and a 404 gives `NotFoundException`. Status 422 leads to `UnprocessableEntityException`, 429 to `RateLimitException`, and 500 or higher to `InternalServerException`. Broader handlers catch a base class, `APIStatusException` or `APIException`. The namespace for all of them is `Anthropic\Core\Exceptions`.